**The `resumption` parameter in the Claude SDK**

`resumption` is the request parameter that enables Resumable Messages, a beta feature under which a turn can pause before Claude finishes and be continued later. The Claude SDK accepts it in its beta Messages methods. Enabling the feature and resuming automatically are separate things. If automatic resuming isn't in use, a tool runner, one of the SDK's helpers, stops when the response hits `max_tokens` or the server timeout.